**Invalid `encrypted_stdout` in `encrypted_code_execution_result` block**

```text
API Error: 400 ... Invalid `encrypted_stdout` in `encrypted_code_execution_result` block
```

Claude Code has no automatic recovery for this error, so the message still reaches you. It concerns the encrypted output of a hosted code execution program that read hosted web search results. Run `/rewind` to step back to a checkpoint before the turn that added the content, or run `/clear` to start a conversation that doesn't carry it. The same two commands apply when a web search decryption error persists.